# Briefing: Vendor APIs in the build-connector Skill

**Where this step sits.** In Anthropic's Small Business plugin, the build-connector skill searches for a connection in a set sequence and halts at the first match: Claude native connectors, then Zapier connections, then a documented API. The discovery file justifies searching first by noting that something usually exists already, and that ten minutes of finding compares with an hour of building.

**What an API is for.** A documented API gives Claude context on what is technically possible. It is never a path to hand-build against. Finding one doesn't stop the search, and neither does failing to find one.

**How to locate it.** Most modern SaaS has an API, the file notes, even when the pricing page is silent about it.

1. WebFetch `docs.<vendor>.com` or `developer.<vendor>.com`.
2. If neither resolves, search the vendor's support knowledge base for "API" and look in the owner's account settings for an API key section, which proves an API exists even without documentation.
3. If that also fails, check the vendor's community forum for integration questions.

**What to establish.** SDK docs, tutorials and marketing pages are skipped. The items to settle are these:

- The auth method, where OAuth and tokens are fine and password-only is a problem worth flagging.
- Rate limits, which decide whether a daily pull is viable.
- The specific endpoints needed, not the whole API.
- Whether the owner's plan includes API access. This should be checked early, because access is frequently gated to higher tiers.
- Whether writes are supported.
- The changelog, read as context on the tool's reliability.